**Worked example: a "midput" that became a skill**

In "How the Claude Code team uses Artifacts," Kevin Martin reports that the user research (UXR) team has a name for the half-finished work Claude makes between the inputs and the outputs: "midputs." For software development, the input is often an idea or hypothesis, the midput is a prototype artifact, and the output is a formal CR, assuming the prototype holds up. One engineer's case shows a midput from start to finish.

1. **The situation.** An engineer on the Claude Code team was about to build something with a lot of open design choices.
2. **The request.** The engineer asked Claude to put every design decision on one artifact.
3. **The contents.** Each decision came with a description, a diagram, an example, and Claude's recommendation with supporting evidence.
4. **The choices.** The next morning the engineer submitted their picks and overruled Claude on a couple of them.
5. **The build.** Claude started building it in the repo, and the midput had done its job.
6. **The reuse.** The engineer liked the format enough to have Claude save it as a skill that could be rerun later.

The last step matches the team's general advice about ephemeral artifacts, the ones that are useful for a short time and never maintained: save the prompt or layout before throwing the artifact away. Several of the team's examples had a limited shelf life, yet parts of them were kept for future use.

Another ephemeral artifact appears at the review stage. The team sometimes has Claude build a review brief that explains a batch of changes posted for review. It starts from first principles, because the reviewer often has little or no context, and it is discarded once that batch merges.